**`command` and `restart`: what Claude fills in**

`command` and `restart` are the input fields that Claude sets when it calls the Claude API bash tool (`bash_20250124`). `command` holds the bash command to run, and it is required unless `restart` is used:

```json
{"command": "ls -la *.py"}
```

`restart` is optional. A value of `true` asks the application to restart the bash session:

```json
{"restart": true}
```